A freelance developer has just been hired to add video calls to a tutoring company's booking site. She has never built on Zoom, and she doesn't want to read the entire documentation tree just to learn where to begin.

The Zoom Plugin is meant for this position. It is a partner-built Claude plugin kept in the `partner-built/zoom-plugin` directory of Anthropic's knowledge-work-plugins GitHub repository, and its purpose is planning, building, and debugging Zoom integrations. It helps choose the right Zoom surface, meaning the Zoom product to build on, then shape the implementation, debug failures, and route into the right Zoom references.

To use it, she installs that directory as a local Claude plugin. The manifest is at `.claude-plugin/plugin.json`. Her first step could be the `/start` workflow, which takes a Zoom app idea and routes it to the right product and build path.